Raise the client timeout, switch to the `/v1/messages` route, or turn on a proxy keepalive with `sse_keepalive_ping_interval_seconds`: any one of these avoids a timeout problem that arises when Claude thinks for a long time behind a gateway. The Claude API holds the stream open with empty events, but some routes throw those events away, and an app that never displays thinking summaries is just as exposed. The routes in question are the LiteLLM gateway's OpenAI-format ones, for example `/chat/completions`.